Enabling HTML previews and getting Claude to reach for the question tool are separate jobs in the Claude Agent SDK's AskUserQuestion HTML previews demo, written in TypeScript. The first job belongs to `toolConfig`. For the second, the demo nudges Claude to ask before acting and leaves it only one tool, using `permissionMode: "plan"` and `tools: ["AskUserQuestion"]`:

```ts
permissionMode: "plan",          // nudges Claude to ask before acting
tools: ["AskUserQuestion"],      // only this tool is available
toolConfig: { askUserQuestion: { previewFormat: "html" } }
```